**Two runner options for acting mid-response**

To have a desktop or browser action begin before Claude finishes its response, you set two options on the tool runner, the SDK component that drives the agentic loop for the beta computer and browser toolsets. Plan for two consequences. Your loop over the runner will receive streams where it used to receive messages. And an action that has started still occurs when the response gets cut off or the loop ends early. In TypeScript the options are `stream: true` and `runToolsEagerly: true`; in Python they are `stream=True` and `run_tools_eagerly=True`.